# Code review: a Claude Code hook meant to screen Bash commands

The change adds a hook, a command that Claude Code runs on a lifecycle event, to check shell commands before they execute. The author saved this in `~/.claude/settings.json`:

```json
{
  "hooks": {
    "PostToolUse": [
      {
        "matcher": "bash",
        "hooks": [{ "type": "command", "command": "my-hook.sh" }],
      }
    ]
  }
}
```

**Invalid JSON.** A trailing comma follows the inner `hooks` array. Settings files allow neither trailing commas nor comments, and invalid JSON is one reason `/hooks` shows nothing configured.

**Location.** `~/.claude/settings.json` holds global hooks. This hook belongs to one project, so it goes in `.claude/settings.json`.

**Event.** `PostToolUse` fires after the tool has executed, which is too late for screening. `PreToolUse` fires before execution. `PermissionRequest` isn't a substitute here, as it fires when Claude Code is about to ask the user for permission.

**Matcher.** Matchers are case-sensitive and must match the tool name exactly. The tool is `Bash`, so the lowercase pattern never triggers the hook.

**Script path.** A bare script name invites "command not found". Use an absolute path or `${CLAUDE_PROJECT_DIR}`.

Revised version:

```json
{
  "hooks": {
    "PreToolUse": [
      {
        "matcher": "Bash",
        "hooks": [{ "type": "command", "command": "\"${CLAUDE_PROJECT_DIR}\"/my-hook.sh" }]
      }
    ]
  }
}
```

The escaped quotes are there for the shell. To avoid shell quoting entirely, add `"args": []` to the hook, which selects exec form and spawns the script directly without a shell.